Turning on Resumable Messages alters two things about a Claude API refusal, the response produced when a safety classifier declines a request. First, the block that was interrupted is left out of `content`. Second, the response can return a token for resuming on another model. This resume token takes the place of the fallback credit token, the one otherwise redeemed to avoid paying for a second cache write.